**`helm upgrade cma-server` plus a dispatcher restart renews the environment key**

`helm upgrade` on the `cma-server` chart, followed by a rollout restart of `cma-dispatcher`, renews the environment key that the self-hosted Claude Managed Agents Helm charts created on a Kubernetes cluster:

```bash
helm upgrade cma-server kubernetes/server/chart --namespace cma-server -f cma-server-values.yaml --wait
kubectl -n cma rollout restart deployment/cma-dispatcher
```

The first command stores the new key. The second restarts the dispatcher, the component that polls the server for work, so that it reads that key. Run the pair at least once in the key's last 60 days, working from the top directory of the installed release's archive.